# Cache invalidation versus thinking-block invalidation in the Claude API

A change made partway through a conversation can break two different things. One is the prompt cache, which has tools, system and messages levels. The other, on models with preserved thinking, is the validity of the thinking blocks that a request sends back. Losing the cache means content is reprocessed, whereas returning invalid thinking blocks can produce a 400 error.

| Change | Prompt cache | Thinking blocks (models with preserved thinking) |
| --- | --- | --- |
| Modifying a tool definition | All levels invalidated | Blocks after the edit become invalid |
| New `tool_choice` | Messages cache invalidated | Remain valid |
| New `output_config.effort` | Messages cache can be invalidated; on some models, tool and system caches too | Remain valid |

**Edits that risk the error.** Rewriting the tools, the system prompt or an earlier message invalidates the thinking blocks that follow. Adding the web search tool counts as such an edit. The safe route is to append a message that changes the tools or instructions.

**Changes that leave thinking intact.** Both `tool_choice` and the effort level can vary without affecting thinking blocks. The field is spelled `toolChoice` in Java and PHP and `ToolChoice` in C# and Go. When `tool_choice` has to vary mid-conversation, consider setting `cache_control` breakpoints ahead of the point of variation. An explicit default effort is equivalent to sending no effort value.

**Further cache effects.** Changing `disable_parallel_tool_use`, or switching between having images and having none, invalidates the messages cache. A change to thinking parameters always invalidates the messages cache, and it reaches the tool and system caches on models that render the thinking configuration ahead of them.